**Q: I'm pretty new to Zoom development. A client keeps telling me they want "recording" in the app we're building on the Zoom Video SDK. I figured a Video SDK session is basically a Zoom Meeting under the hood, so they must mean the usual cloud recording, right?**

Not necessarily. The Zoom plugin for Claude, in Anthropic's knowledge-work-plugins repository, covers this in its Video SDK Linux note "Cloud Recording (Video SDK vs Meetings)". According to the note, Video SDK sessions have a different lifecycle from Zoom Meetings, whose cloud recordings are managed through Meeting product settings and REST APIs.

It also points out that some "recording" requests are actually "I want media output". The word is "some", so your client's request may or may not be one of them. Clarify with them which one they mean.